**How Claude Code keeps git-transformed files from being uploaded unchanged**

Git changes some files before it stores them; a clean filter that encrypts a file is one example. An upload that missed the attribute rule for such a file could deliver the on-disk copy to the cloud. Claude Code guards against this when it uploads a local repository for a cloud session or a branch ultrareview, its cloud-run code review. If `attr.tree`, `core.attributesFile` or `core.ignoreCase` is set in a way the upload can't follow, Claude Code sends nothing at all and stops with a message that begins "Not uploading this working tree".